**Verifying an Okta SSO setup for Claude**

Verification is the last step of setting up Okta single sign-on (SSO) for Claude, and it has two checks. First, if SCIM is enabled, the admin looks at the provisioning logs to confirm that people were successfully created in Claude. SCIM is Okta's automatic provisioning of assigned people, available on Enterprise plans and eligible Console organizations. Second, a test user completes SSO, and the admin verifies that the user lands in the organization's workspace.